**`access_denied` in Enterprise Managed Auth token requests**

`access_denied` is the error that a connector's authorization server returns when an identity assertion (the signed JWT Claude presents) is valid but the user isn't a member of the customer's workspace or has no seat in it. It follows ID-JAG section 4.4.3 and applies to both Claude-issued and identity provider-issued assertions. The server names the cause in `error_description`, and administrators see that text when they test the connection. Enterprise Managed Auth is a feature of Claude Team and Enterprise plans.